A student named Tobias is writing his first test fixture for a Model Context Protocol (MCP) server. He wants the smallest piece of JSON that counts as a text reply from a tool, and he suspects that he has been padding his fixtures with fields nobody asked for.

The type he needs is `TextContent`, the MCP object for text provided to or from an LLM. Under schema version 2026-07-28, its minimal form has just two keys:

```json
{
  "type": "text",
  "text": "Tool result text"
}
```

The `type` key carries the fixed value `"text"`, and the `text` key carries the message itself as a string. Both are required. The only other fields that `TextContent` defines, `annotations` and `_meta`, are optional, so Tobias can leave them out of his fixture.